**`.ToParam()` is absent from the Anthropic C# SDK**

`.ToParam()` would be a method that turns a response block into its request form, but C# has no such method. The gap shows on the beta Messages endpoint of the Claude API, where responses contain `BetaContentBlock` and requests take `BetaContentBlockParam`. The first type is not assignable to the second. The supported route is to pass a block's `Json` property to the param type's constructor.

```csharp
BetaContentBlock b = resp.Content[0];
// b is not assignable to BetaContentBlockParam, and b.ToParam() does not exist
var param = new BetaContentBlockParam(b.Json);
```